A small studio builds a language-tutoring app on the Claude API and manages its account in Claude Console. Its lead developer hears that plugins can be listed and published through code and wants to add that step to the studio's deployment script.

The feature he heard about is the Plugins API, the set of endpoints under paths such as `/v1/organizations/plugins` for inventorying and managing an organization's plugins. His studio cannot use it. The Plugins API is available only to organizations on a Claude Enterprise plan, and Claude Platform (Claude Console) organizations are excluded. Organizations with HIPAA readiness enabled are excluded as well. Before writing any integration, a developer should confirm two things: the organization is on a Claude Enterprise plan, and HIPAA readiness is not enabled for it.